**Briefing: SmartBear MCP in the Claude marketplace**

SmartBear MCP is a plugin listed in the Claude marketplace, at claude.com/marketplace/plugins/smartbear-mcp. What the plugin provides is an MCP server. MCP stands for Model Context Protocol, and in this case the server's stated job is to give AI access to SmartBear tools.

The listing describes the plugin in a single line: "MCP server for AI access to SmartBear tools, including BugSnag, PactFlow, QMetry, Reflect, Swagger, Zephyr and QTM4J."

Seven SmartBear tools are named in that description:

1. BugSnag
2. PactFlow
3. QMetry
4. Reflect
5. Swagger
6. Zephyr
7. QTM4J

All seven appear under one plugin and one server, so SmartBear MCP is the marketplace entry to look at whether the tool of interest is BugSnag, Swagger or QTM4J. Because the description introduces the names with the word "including", the seven are presented as tools that the server covers rather than as a closed list. The marketplace page for SmartBear MCP carries an "Add to Claude" link, which opens in a new tab.